After hand-editing a settings file, a data engineer named Ingrid wants to know whether she broke it. She would like a quick check from her shell, without opening a conversation with Claude and without anything being modified.

Claude Code's terminal command fits:

```
claude doctor
```

It prints installation and settings diagnostics, which is how to find invalid settings files. The output is read-only, and no session starts.

Claude Code also has `/doctor`, typed inside a running session. That version is the full checkup: it proposes fixes and asks before it applies them. Ingrid can use `claude doctor` when she only wants to look, and switch to `/doctor` in a session when she wants help repairing what turns up.